A Model Context Protocol (MCP) group that drafts its charter can define its own mission, scope and operations, but it cannot use that charter to set aside the requirements shared by all groups. Those requirements cover Working Groups and Interest Groups alike, and wherever the two types are treated differently, the rules say so explicitly. The shared rules are the Group Governance part of SEP-2149, the Specification Enhancement Proposal created 2025-01-15 that is now Final and retained as a historical record of the accepted design.